**Q: I'm writing my first custom React component for the email agent demo (claude-agent-sdk-demos repo). What gets passed into it, and how would a button in it make the backend do something?**

Your component receives two props, typed by the generic `ComponentProps<T>` interface in TypeScript, where `T` is the type of your state:

```typescript
interface ComponentProps<T> {
  state: T;
  onAction: (
    actionId: string,
    params: Record<string, any>
  ) => void;
}
```

`state` holds the current UI state data, which is what you render. `onAction` triggers an action from the component: pass the action's ID and an object of parameters. If you have defined an action with the ID `update_my_state` that takes a `name` parameter, a click handler can call `onAction('update_my_state', { name: 'New item' })`. The function returns `void`, so it gives the component no result to read.